**No pass/fail metric in my eval. Which score leads the hillclimb report?**

*We grade our Claude summarizer on a judge score and a verbosity number.*

With no `binary`-kind metric, the `/claude-api hillclimb` report uses `metrics[0]`, the first entry of the `metrics` list in `_state.json`, as its headline. This ordering makes `quality` the headline:

```json
"metrics": [
  {"id": "quality",   "kind": "judge"},
  {"id": "verbosity", "kind": "float", "better": "lower"}
]
```

Swap the two entries and `verbosity` leads instead. The rule changes once you add a binary metric such as `{"id": "pass", "kind": "binary", "label": "Pass"}`: the first `binary`-kind metric becomes the headline wherever it sits in the list. Order the list with both rules in mind.